Kenji joins a team partway through its study of an old insurance system. He opens the project folder, finds a dozen files, and cannot tell which step produced which.

The Code Modernization plugin for Claude Code ties each early stage to named artifacts, and its `modernize-status` command lists them:

- intent: `INTENT.md`, what the person wants, written by `/code-modernization:modernize`
- preflight: `PREFLIGHT.md`
- assess: `ASSESSMENT.md` and `ARCHITECTURE.mmd`
- map: `topology.json`, `TOPOLOGY.html`, `*.mmd` and `extract_topology.*`
- extract-rules: `BUSINESS_RULES.md` and `DATA_OBJECTS.md`

Kenji starts with `INTENT.md` to learn what his team asked for. If `topology.json` is present but `BUSINESS_RULES.md` is absent, the map stage has left output and extract-rules has not.